**Which fields are mandatory in Claude Code's `inferenceIdpOidc` object? I assumed the issuer URL always was.**

The issuer is not always required. In `inferenceIdpOidc`, the managed setting (Claude Code v2.1.347 or later) for company sign-in to an LLM gateway, the field you must always supply is `clientId`, a string holding the client ID your identity provider gave you. The `issuer` string, your provider's issuer URL, is needed unless you give both endpoints directly: `authorizationUrl` for the authorization endpoint and `tokenUrl` for the token endpoint. Setting just one of those two doesn't excuse you from `issuer`. One more field becomes required conditionally: `scopes`, when `bearerTokenType` is `"access_token"`.